**What happens to a workflow in a local Code session of Claude Desktop if I hit my plan's usage limit in the middle of it?**

It can pause and pick up again later. Claude Desktop v5.11492.5 (2026-11-13) changed workflows in local Code sessions to pause at your Claude plan's usage limit and continue after the limit resets. Two conditions both have to hold: the reset must be within a day, and the "Auto-continue when limits reset" setting must be on. If you want a long workflow to carry on by itself after the reset, make sure that setting is turned on. The change was described for local sessions specifically.